Priya runs IT for a logistics company that now manages Claude Code from the Enterprise Admin Console. Her draft announcement says only "please log in again." Console settings apply only once a developer signs in to the organization, so the message to each developer should cover more:

* The organization name to select in the browser
* How to get provider credentials, or sign in to the gateway, Amazon Bedrock proxy, Google Cloud, or Microsoft Foundry
* How to set a proxy or certificate, if the managed settings on their computers used to set one
* What the OpenTelemetry collector gets from their sessions, if one is set
* What administrators can see when Claude Code downloads the settings, if usage analytics is on
* The sign-in steps, and what the sign-in changes

Priya sends it the same day she removes the old managed settings, because neither those nor the console settings apply until a developer signs in.